**How do I deliberately move a structured outputs request off Claude Sonnet 5.5 to a later model?** *We're ready to migrate, and I'd like to know what I have to change.*

Name the later model yourself. A Claude API request that carries a schema leaves Claude Sonnet 5.5, Claude Mythos Preview or any other model numbered 5.5 or lower for a later model in just two cases: the later model appears in `model`, or it appears in a `fallbacks` entry for server-side fallback. Relying on a model alias won't do it, and neither will `fallbacks: "default"`.

Check your schema before switching. The earlier models accept most keywords that aren't part of JSON Schema, such as OpenAPI's `nullable`, while later models return an error for them.